No memory tool in Claude Managed Agents on Amazon Bedrock (beta) redacts, so a session never shows up as the party that redacted a memory version. That party is always a person, an IAM role, an IAM user or an AWS account's root user. A redacted version names it in `redacted_by` and gives the time in `redacted_at`; until a redaction happens, the two fields hold `null`.